To look for a pattern that neither a protein structure nor a set of variant notes reveals by itself, a scientist can ask Claude for four things in one message. Claude is asked to read each variant's note, sort the variants into groups by described effect, place them on a rotatable, clickable 3D structure, and report the pattern that emerges. This is the prompt for the human hemoglobin exercise in Claude Academy's AI Fluency for Scientists (beta).